**Both storage settings list several buckets. What do I pick?**

*Claude Platform, EFS workspace, bucket already confirmed as able to receive Transcripts.*

Pick one bucket and use it for both settings. For a workspace on Enterprise Frontier Safeguards (EFS, in beta), open its Data retention page in the Claude Console at platform.claude.com/data-controls/retention. Choose the same customer-owned bucket under **Safety Case and Transcript storage** and under **Sealed Safety Data storage**.

Be careful about reading too much into the save result. A save with two different buckets can succeed, yet the bucket that you chose for **Safety Case and Transcript storage** might not receive any Transcripts or Safety Cases. Matching the two selections avoids that risk.